Top retrieval quality across general content and multiple languages is the reason to pick one particular Voyage AI by MongoDB text embedding model when building search for a Claude app. It accepts a context of 32,000 tokens and outputs 1024 dimensions unless you choose 256, 512, or 2048. Its previous generation, `voyage-3-large`, has identical context and dimension figures. The model with the best general-purpose and multilingual retrieval quality is `voyage-4-large`.